A sales team that organises its pipeline in MEDDIC, SPICED or objection-tracker views can have Claude answer in that same shape, because Claude is able to pull the saved view itself. Direct queries are possible too, covering deals, companies and contacts along with the CRM fields attached to them. Both kinds of pipeline question are served by Claap, a plugin listed in the Claude marketplace.